`bundle_domain` is the object type returned when you create a domain entry (a host allow or block rule) with the Claude Tag API, in beta for Claude Enterprise organizations only. It carries an `apr_` ID and has the defaults filled in. Within `match`, a wildcard host matches subdomains, and path patterns match only some paths. An allow entry looks like this:

```json
{
  "type": "bundle_domain",
  "id": "apr_01Tk7mWb4XcQ9dF2yLs8Vn3e",
  "bundle_id": "capp_011CZkZjLP1cWxj5EtMmdgbq",
  "match": {
    "hosts": ["status.example.com"],
    "ports": [443],
    "methods": ["GET", "HEAD", "OPTIONS"],
    "path_patterns": null,
    "condition": null
  },
  "action": { "type": "allow" },
  "read_only": false,
  "created_at": "2026-12-16T10:12:45Z",
  "updated_at": "2026-12-16T10:12:45Z"
}
```